Claude is used by legal teams for seven kinds of work that Anthropic lists in its guide "Claude for the legal industry": contract review and redlining, legal research, M&A (mergers and acquisitions) diligence, privacy impact assessments, matter management, regulatory monitoring, and outside counsel oversight. Anthropic presents this list as what it is seeing in action among legal teams.